**Safe to publish whatever auto-resume returns?**

*Our pipeline generates long articles with Claude and posts them unattended. Now that the SDK resumes for us, I'd like to drop the completeness check.*

Keep the check. Automatic resuming for the Resumable Messages beta, such as `BetaAutoResumeMiddleware` in the Anthropic Python SDK, can return an unfinished response in two cases. The turn may use up the limit you set on resuming requests before Claude is done. It may also get no resumption token, which leaves the SDK nothing to resume with; short responses in particular might not receive one. Inspect the last response before posting. A `stop_reason` of `end_turn` tells you that the turn is finished.